**We already run a Claude apps gateway for the Claude Code CLI. How do we point Claude Desktop at it?**

Claude Desktop uses the same self-hosted gateway through a different MDM key, and the setup has two halves. In Claude Desktop's managed configuration, set `bootstrapUrl` to `<listen.public_url>/user/bootstrap`, substituting your gateway's `listen.public_url` value. Then opt the user's gateway policy in by adding a `desktop` key to it.

The gateway server must run Claude Code v2.1.203 or later. After the connection is made, Claude Desktop sends model requests from every enabled tab through the gateway.